An aquarium-supply retailer has two chores to automate. One compares care requirements for each fish species across many breeder sheets and supplier guides. The other writes a single tank-maintenance tip per week. Should both get a team of agents?

Only the first. In Claude Managed Agents, dynamic workflows are meant for jobs that split across agents or have many pieces: reviewing hundreds of documents, cross-checking many sources, or repeating the same step across many items. The species comparison qualifies, so its agent config includes:

```yaml
multiagent: {type: "multiagent_20261001", workflows: {type: "enabled"}}
```

Its system prompt also states which tasks call for a workflow run, and its session needs a budget, since each agent in a run consumes tokens. The weekly tip is a simple job and goes without workflows. They also stay off whenever the owner has declined them or asked to keep the agent's cost down.